An engineering lead at a logistics startup is preparing an AI agent for real customers. The agent has to find web pages, pull content out of them and investigate open questions, and he would prefer a single service for all of this over three separate ones.

Tavily, which has a connector listing in the Claude marketplace, addresses that wish directly. The listing describes Tavily as "One API for search, extraction, and research," so the three jobs he has in mind sit behind the same interface. It also says Tavily is "Built for the accuracy, speed, and security production agents require." That second statement is the listing's own claim about Tavily, and it names the three qualities that a team moving an agent into production would want to check.